`aws_s3_bucket.retention` and `aws_kms_key.retention` are the bucket and key that the Terraform file creates for Claude's Enterprise Frontier Safeguards (EFS). The bucket is defined with these settings, where the template version is `"2"`:

```hcl
force_destroy       = false
object_lock_enabled = false
tags                = { "anthropic-efs-template-version" = local.template_version }
```

The KMS key is `SYMMETRIC_DEFAULT`, with rotation enabled and a deletion window of 30 days. Its policy has two statements. The owning AWS account's root gets `kms:*`, and the S3 service may call `kms:GenerateDataKey`, for that account and bucket only, to encrypt inventory reports.